**Can we scan skill uploads from some teams but not others?**

*We're on Claude Enterprise and use custom roles. Is the security scan all-or-nothing for what people upload for themselves?*

No. When an Enterprise organization uses custom roles, the scan of members' personal uploads and edits is controlled role by role. Each role has a capability named **Skill and plugin security scanning**, and you turn it on for every role whose members should have their own skills and plugins checked for signs of misuse. Skip a role with care: a member who has the capability in none of their custom roles goes unscanned, and so does what they share. Scanning doesn't apply to organizations using customer-managed encryption keys (CMEK), zero data retention (ZDR), or HIPAA configurations.